One input image, passed with `--image`, is all that a certain QuickDesign video model will take, and there is no reference grammar (tags like `@Image1`) for pointing to images from the prompt. Sound can still be produced by way of `generate_audio`, although the QuickDesign skill rates the resulting voice character as generally weaker than Seedance for speech. These limits describe Kling 3 Pro in the QuickDesign CLI.